`config` is the optional attribute that holds the environment configuration of `anthropic_beta_environment`, a resource in the Anthropic Terraform provider. It offers two environment types, `cloud` and `self_hosted`, and each is optional. The `cloud` type accepts `networking` (the network configuration policy) and `packages` (the package manager configuration). The `self_hosted` type has no documented nested attributes.

```terraform
config = {
  cloud = {
    networking = {
      limited = {
        allow_package_managers = true
      }
    }
    packages = { pip = ["pandas", "numpy"] }
  }
}
```